**`filter` values for `read_page`**

`filter` is an optional input that decides which elements `read_page` returns in the Claude API's browser use tool, `browser_toolset_20260801`. Leaving it out yields every visible element. `"interactive"` narrows the result to visible interactive elements, while `"all"` widens it to include elements outside the viewport:

```json
{ "filter": "interactive" }
```

Whatever the setting, the output is the page's accessibility tree rendered as text, and each element carries a reference tag such as `[ref_2]`. Your application's executor builds this output from the browser it runs.